**My Zoom Layers app feels sluggish. What should I check first?**

The Layers API reference in the Zoom plugin (anthropics/knowledge-work-plugins) lists seven performance tips for Zoom Apps SDK layouts. Use `requestAnimationFrame` for animations. Minimize draw calls and batch updates when possible. Pre-render a complex background into a single canvas `ImageData`. Keep `zIndex` values low, in the 0–10 range. Clear elements you no longer use to free resources. Test on lower-end hardware. For full-screen images, tile the screen, because of the HiDPI limitation: `drawImage()` does not directly support HiDPI image sizes.